**Q: I like the `fmt` package and would rather state where my output goes than rely on a logger's default. Is there a safe way to keep using `fmt` in a STDIO MCP server in Go?**

A: Yes. Use the variants that take a destination and pass them `os.Stderr`. Both `fmt.Fprintf(os.Stderr, ...)` and `fmt.Fprintln(os.Stderr, ...)` write to stderr explicitly, which keeps standard output free for the JSON-RPC messages of a STDIO-based Model Context Protocol (MCP) server:

```go
fmt.Fprintln(os.Stderr, "Processing request")
```

Watch the function names closely. Plain `fmt.Println()` and `fmt.Printf()` write to stdout, which corrupts the JSON-RPC messages and breaks the server, so those two remain off limits on STDIO. `log.Println()`, which defaults to stderr, is the other recommended option.